**The `settingSources` default and Claude Agent SDK v0.1.0**

`settingSources` is the Claude Agent SDK option that selects which filesystem settings `query()` loads. Its default changed briefly in v0.1.0, when omitting the option loaded no filesystem settings at all. That change was then reverted, and omitting the option currently loads user, project, and local settings. Because of the reversal, a project migrating from the Claude Code SDK to the Claude Agent SDK has no migration step to perform for settings sources.